After building the project environment, a product manager who codes on weekends opens one of the agent notebooks in Jupyter and can't find the new environment in the list of Python runtimes.

The missing step in the Claude Agent SDK cookbook, which lives in the `claude_agent_sdk` directory of Anthropic's claude-cookbooks repository, is registering the project's virtual environment as a Jupyter kernel so that the notebooks can use it. Running `uv sync` creates the environment; this command makes it available as a kernel:

```
uv run python -m ipykernel install --user --name="cc-sdk-tutorial" --display-name "Python (cc-sdk-tutorial)"
```

The kernel's internal name is `cc-sdk-tutorial`, and its display name is "Python (cc-sdk-tutorial)". That display name is the entry he should pick when opening a notebook. This uv environment is the one kernel that every notebook in the directory runs on.